**Decision Review: How Inscribe Selected Claude**

Inscribe builds AI Risk Agents, products that automate risk management work for banks and fintechs. Anthropic's case study records the questions that shaped the company's choice of AI technology.

**What had to be fixed?** Digital transactions were surging and fraud tactics were growing more sophisticated, according to the case study. Manual review had turned into a bottleneck that hindered growth and customer satisfaction, particularly at emerging fintechs and digital-first banks.

**Which criteria decided the evaluation?** Inscribe evaluated AI technologies and chose Claude for speed, accuracy and privacy measures. CTO and co-founder Conor Burke said: "Claude stood out for its performance, low latency, and ability to scale costs according to task complexity."

**How was sensitive data weighed?** Burke marked privacy as crucial: "Claude's approach to data privacy aligned with our need to protect sensitive financial information."

**Did it fit the existing stack?** Inscribe's infrastructure was already on Amazon Web Services (AWS), and Claude integrated with it. By Burke's account, testing and deployment of Claude in Amazon Bedrock began within a day, which let the team iterate on and refine its agents quickly.

**What did the choice support?** One product built on it is the AI Fraud Analyst, described as recently launched at the time of the case study. Burke said that in about 90 seconds it can detect fraud in images and PDFs, verify applicant details through KYC (know your customer) and KYB (know your business) checks, uncover risky transactions and provide auditable risk reports.